The `processing_status` field of a Message Batch, in Claude's Message Batches API, does not jump to `ended` when the batch is canceled. It first reads `canceling`. Cancellation is final only once the field becomes `ended`, and a Python program can wait for that with the ordinary polling loop:

```python
import time
import anthropic

client = anthropic.Anthropic()
MESSAGE_BATCH_ID = "msgbatch_01HkcTjaV5uDC8jWR4ZsDV8d"

client.messages.batches.cancel(MESSAGE_BATCH_ID)

while True:
    message_batch = client.messages.batches.retrieve(MESSAGE_BATCH_ID)
    if message_batch.processing_status == "ended":
        break
    time.sleep(60)
```

The loop is identical to the one used for a batch that completes normally.